**Structured Outputs in the Anthropic Ruby SDK**

Structured Outputs reached the Anthropic Ruby SDK in two steps. Version 1.15.0 (2025-11-14) added support for the structured outputs beta. Version 1.17.0 (2026-01-29) then added Structured Outputs support in the Messages API. That second release also changed where the message format is sent: it migrated to `output_config`, in place of the earlier `output_format`.